A patent-search company lets analysts launch broad prior-art sweeps, and its backend polls spend on a timer, planning to attach a ceiling to any job that looks expensive.

That plan fails on Claude Managed Agents (beta), because a session budget can't be added to a session that already exists. The budget has to be set when the session is created. It then caps the session's spend, including dynamic workflow runs, the many-agent jobs that the agent starts for large tasks. Its `max_list_cost.amount` is in cents.

When a sweep reaches the budget, its runs pause. The client may see `workflow_run.status_idle`, an event that doesn't say why the run was paused. If the analyst approves more spend, raising or removing the budget resumes the runs that it paused, and `workflow_run.status_running` is sent again.